**`connector_request_denied` (HTTP 400)**

`connector_request_denied` is the error code that the Admin API's Approve Connector Request endpoint returns, with HTTP status 400, when the Connector Request for a directory connector was denied and no member is waiting on it. Such a request cannot be approved. One fix is to enable the connector in claude.ai's settings. The other is to remove any Connector Request Block (which keeps members from asking for the connector) and approve after a member asks again. The endpoint is in beta for Claude Enterprise organizations only, not Claude Console organizations or those with HIPAA readiness enabled.